The Claude Tag Stripe connector authenticates to Stripe with a credential that belongs to Claude. It does not use any person's credential. An admin creates the key in Stripe and enters it in the connect form field labeled **Claude's secret key**, and Claude then uses that key when it answers billing and subscription questions in channels where the connector is on.